# Choosing a delivery mode for MCP Events

The Events extension to the Model Context Protocol (MCP), as accepted in SEP-3415 (created 2026-10-05), lets a client receive events from upstream systems in three ways: poll, push and webhook. Modes are advertised per event type and none is mandatory, so start by checking which ones the event type you want supports.

| Mode | Method | How events arrive |
| - | - | - |
| Poll | `events/poll` | In an ordinary request/response exchange |
| Push | `events/stream` | As notifications on a long-lived request |
| Webhook | `events/subscribe` | As signed POSTs from the server to a registered `https` callback URL |

**Is the server stateless or serverless?** Such a server cannot hold a connection for each subscriber, which counts against push and its long-lived request. Consider poll or webhook.

**Is the client behind NAT?** It has no public endpoint at which to receive a callback, so webhook does not fit. Consider poll or push.

**Is the client sensitive to battery use or cost?** It should not poll. Consider push or webhook.

**Is the client unable to hold a stream open?** MCP's existing notifications cannot reach it. They travel only on an open `subscriptions/listen` stream, so a disconnected client gets nothing, and since they carry no cursor, what happens in the gap is lost without the client knowing. Poll and webhook do not rely on the client keeping a stream open.

Choosing webhook brings one continuing duty. The registration operates under a TTL (time to live), and refreshing it is the client's job. The callback URL must use `https`.

These constraints are why the extension has three modes: any single mechanism would strand at least one of the stateless server, the client behind NAT or the battery-sensitive client.